**The Workflow tool result and the script path**

The Workflow tool's result includes the path to the JavaScript orchestration script of a Claude Code dynamic workflow. The runtime persists that script under the session's directory in `~/.claude/projects/`. A Python Agent SDK program can capture the path from the `ToolResultBlock` text while streaming and open the file after the run. The regex below scrapes plain text and is a demo convenience from the Claude Cookbook, not a stable API.

```python
SCRIPT_PATH_RE = re.compile(r"Script file: (.+?\.js)")

text = block.content if isinstance(block.content, str) else str(block.content)
if match := SCRIPT_PATH_RE.search(text):
    info["script_path"] = match.group(1)
```